`BetaMessageParam` is a union type in the Claude API's beta Messages reference, the reference that documents `POST /v1/messages`. A value of this type is one of three message types: `BetaUserMessageParam`, `BetaAssistantMessageParam` or `BetaSystemMessageParam`. The union has no members beyond those three.

```
BetaMessageParam = BetaUserMessageParam or BetaAssistantMessageParam or BetaSystemMessageParam
```